Someone browsing the Claude marketplace on claude.com for a plugin that covers the Agentforce Agent Development Life Cycle will find it under a short name. The listing takes the initials of the last four words (Agent, Development, Life, Cycle) as its title, so the plugin appears as ADLC. Its address in the plugins area of the marketplace ends in /plugins/adlc.